`type`, `error`, and `request_id` are the top-level keys of a Claude API error body, which is always JSON. The outer `type` is `"error"`. The `error` object always holds its own `type` and a `message`, and `request_id` supports tracking and debugging.

```json
{
  "type": "error",
  "error": {
    "type": "not_found_error",
    "message": "The requested resource could not be found."
  },
  "request_id": "req_011CSHoEeqs5C35K2UUqR7Fy"
}
```

Here the inner `type` value, `not_found_error`, names the kind of failure.